About an hour is the window within which a changed workspace rate limit takes effect on the Claude API. Someone who has just set an override, or cleared one, should allow for that period before expecting the workspace to be held to the updated value. The timing applies to changes made through Set Workspace Rate Limits, which is part of the beta organization API.